Marcus, a finance analyst, has linked several tools to his own claude.ai account. When his team wants Claude to answer warehouse questions in their channel, he assumes that his personal setup and his Snowflake login will carry over, and he offers to share them.

That isn't how Claude Tag reaches Snowflake. The Claude Tag Snowflake connector is separate from members' personal claude.ai connectors. It calls Snowflake's HTTP API, and Claude connects with its own credential, not with Marcus's or any other person's.

What the team needs is an admin who creates a dedicated Snowflake user for the agent, generates a programmatic access token for that user, and adds the connector under **Organization settings > Claude Tag > Claude's connectors**. Claude can then run read-only queries in any channel where the connector is on.